Eight Canva designs produced one after another, each generated, awaited and shown before the next begins, leave a business owner watching a slow drip for 10 minutes. That example comes from the gotchas file of canva-creator, a skill in Anthropic's Small Business plugin (GitHub repository anthropics/knowledge-work-plugins). To avoid the wait, the skill has Claude launch every design in the current batch together and poll the jobs concurrently. When all of them have completed, Claude exports each design and checks it visually, and nothing is presented to the owner until that verification is done.